Sofia is writing a crash alert for two fleets. One keeps its runners alive between jobs, and the other throws each runner away after a single job. She planned to copy one rule to both.

For Claude Code self-hosted environments (public beta, Team and Enterprise plans), the series is `claude_code_self_hosted_runner_sessions_failed_total`, and it is best effort. Real crashes after a session's child process spawns do increment it. On runners that outlive their sessions, with `--drain-grace-sec` above `0`, `rate()` over it is meaningful.

The disposable fleet is one-shot: `--capacity 1` with the default `--drain-grace-sec 0`. Each runner exits moments after its session ends, so Prometheus scrapes rarely catch the increment. There Sofia should treat any non-zero value she sees as worth investigating, and should not read zero as proof of health. Neither rule sees failures before spawn, which show up only in `session_init_errors_total`.